**Q: We set our own `ANTHROPIC_BASE_URL` for Claude Code Action. Test comments still get filtered out of our PRs as usual, right?**

No. With a custom `ANTHROPIC_BASE_URL`, Claude Code Action posts buffered inline comments without classifying them.

A buffered comment is one created through `mcp__github_inline_comment__create_inline_comment` without `confirmed: true`. Normally the action classifies such comments after the session ends, posting real review comments and filtering out test or probe comments, which keeps subagent test comments off pull requests. In your setup that classification does not run, so buffered comments are posted without being sorted into real and test ones. Comments created with `confirmed: true` are not buffered; they are posted immediately.